**I can't find `EnvironmentWorker` on the main `@anthropic-ai/sdk` import. What's the right TypeScript setup for a worker that stays up?**

Import it from the helpers path. This always-on worker serves a self-hosted Claude Managed Agents environment:

```typescript
import Anthropic from "@anthropic-ai/sdk";
import { EnvironmentWorker } from "@anthropic-ai/sdk/helpers/beta/environments";

const environmentKey = process.env.ANTHROPIC_ENVIRONMENT_KEY!;
const environmentId = process.env.ANTHROPIC_ENVIRONMENT_ID!;
const client = new Anthropic({ authToken: environmentKey });
const ctrl = new AbortController();
process.once("SIGTERM", () => ctrl.abort());
process.once("SIGINT", () => ctrl.abort());

await new EnvironmentWorker({
  client,
  environmentId,
  environmentKey,
  workdir: "/workspace",
  signal: ctrl.signal
}).run();
```

The environment key appears twice, once as the client's `authToken` and once as `environmentKey`. `.run()` loops until cancelled, and the `AbortController` supplies that cancellation when SIGTERM or SIGINT arrives. Out of the box the worker runs the built-in toolset. The TypeScript helpers need Node.js 22+, `unzip` and `tar` on `PATH`, and `/bin/bash` at that exact path.